**Running more than 50 Zoom breakout rooms**

Fifty rooms and 500 total participants are the most that Zoom breakout rooms allow on a Standard account. A meeting planned for 80 rooms, or for 700 people, exceeds one of those ceilings. The higher tier listed in the Zoom plugin's breakout rooms reference permits up to 100 rooms and 1,000 total participants, and it is called the Large Meeting Add-on.